A PHP developer maintains a bike-rental site whose chat helper calls the Claude API. The code already catches `Anthropic\EnforcedSpendLimitReachedException`, the class for the monthly spend cap's error code. For a second error code, the developer guesses a similar name directly under `Anthropic\` and finds nothing there.

Each Claude API error code does have a class or constant named after it, but classes for different codes might sit in different namespaces. Three places remove the guesswork. The doc comment on an SDK method lists the class or constant for every code that the method can return. A search of the SDK's source for the class name shows where the class lives. The full list of codes appears under `ErrorDetails` in the API reference.

Once the class is found, its branch goes before any broader branch, such as one for an HTTP status.